Sheet-music arrangements that agents generate for a choir-booking site are offered to directors as downloads. The site's developer is going back to an older version and expects the download links to keep working.

They won't. If a self-hosted Claude Managed Agents deployment used the Files API on 0.20.0, the old release can't serve those outputs. It can also refuse the `self-hosted-files-2026-12-09` beta that clients send.

Do these steps in order, while 0.20.0 is still running:

1. Stop giving agents work.
2. Let sessions finish.
3. Download the outputs that are needed.
4. Have clients stop sending the `self-hosted-files-2026-12-09` beta.

The arrangements have to be downloaded before the redeploy, since afterward the running release has no way to deliver them.